**Troubleshooting Claude in Chrome**

These entries cover Claude in Chrome, the browser extension for paid plans, and its side panel, the Claude pane shown beside a web page.

**On Enterprise, I see the classic side panel instead of a Claude Cowork session.**
The Cowork side panel needs two things enabled for the organization by an owner or admin: Claude in Chrome and Cowork in the cloud. Until both are on, you get the classic experience, so contact your admin. On Max, Ultra, and Team plans the panel runs as a Cowork session, and on Pro it does so as the rollout reaches you.

**I can't find recorded workflows.**
They exist only in the classic side panel. A side panel running as a Cowork session supports skills, plugins, and connectors, which behave as they do in Cowork on desktop. A skill that you save there can be run from any surface.

**Claude reads my tab but can't work with files on my computer.**
Reading the current tab takes no extra setup. Local files, your computer, and Claude driving Chrome from another surface all require the Claude Desktop app to be open and connected, although the session itself runs in the cloud.

**Claude doesn't use Chrome in a new Claude Desktop chat.**
First confirm the connection. Click your initials in the lower left corner, select "Settings," find Claude in Chrome, click "Configure," and toggle the connector on, installing the extension if it is missing. That adds Claude in Chrome to the "Connectors" drop-down in chats. The entry is disabled by default, so enable it by hand in each conversation.